A CRM administrator at a car dealership group wants the customer names and details that agents look up in Zoom Contact Center to stay in step with his own database. A nightly job should compare the two and fix differences.

Zoom Contact Center keeps this as address book information, which falls under two classic OAuth scopes (named permissions that an app requests). The Zoom plugin for Claude documents them in its oauth skill's classic scopes reference. `contact_center_contact:read:admin` gets and lists address books, address book units, contacts and custom fields. `contact_center_contact:write:admin` creates, updates and deletes address books, units, contacts and custom fields.

His job reads with calls such as List address book contacts under the first scope. It then writes with Create, Update or Delete an address book contact under the second, so it needs both.